**Briefing: how Cognition graded Claude Fable 5**

*Context.* Cognition makes Devin, an autonomous AI software engineer, and tests new Claude models inside it. The details below come from Silas Alberti, Cognition's SVP of Research, in a claude.com article dated July 10, 2026.

*Stance on scores.* Cognition has seen models ace a benchmark and then fall apart once its engineers tried to use them. "We've been burned like this a bunch of times," Alberti said. The team therefore puts its own engineers' judgment ahead of any score. Its highest-taste developers run each new model through a real day of work, and the model passes if they would actually keep the code. Alberti's summary is "we trust no eval."

*The benchmark.* Cognition also grades models on Frontier Code, a benchmark it built itself. Existing benchmarks kept rewarding code that passed tests but would not survive in a real codebase. Alberti calls Frontier Code an "anti-slop" standard.

*The result.* On the hardest subset of Frontier Code, the prior Opus model scored around 10%. Claude Fable 5 scored about 30%.

*The reaction.* The team's first response was suspicion: "Is there a bug? This can't be true." At Cognition, a jump on a benchmark usually sets off weeks of argument among engineers about whether the model is really better in practice. With Claude Fable 5, the dogfooding, meaning the engineers' own hands-on use of the model, matched the numbers. "It was kind of a shocker, honestly," Alberti said.